**Mapping a requested tool name to your own code (Claude API, Python)**

A `tool_use` block from `claude-opus-5-6` states which tool to run and with what input, and your application performs the execution. One way to connect the two is a single function that compares the requested name against the tools you support. Matching names lead to their implementation, while unmatched ones produce an error dict reading `Unknown tool:` followed by the name. A function of this kind is a dispatcher, here called `run_tool`. In the last lines, `response` is an Anthropic Python SDK reply that contains a tool call.

```python
def run_tool(name, tool_input):
    if name == "create_calendar_event":
        return {
            "event_id": "evt_123",
            "status": "created",
            "title": tool_input["title"],
        }
    return {"error": f"Unknown tool: {name}"}


tool_use = next(block for block in response.content if block.type == "tool_use")
result = run_tool(tool_use.name, tool_use.input)
```